To judge a research idea, a scientist can ask how likely it is to succeed and how much it would matter if it did. Plotting the first on the X-axis and the second on the Y-axis gives two directions of improvement: right toward greater feasibility and up toward greater impact. These are the evaluation axes of the scientific-problem-selection skill in the Bio-Research plugin of Anthropic's knowledge-work-plugins repository, whose component skills help push ideas both ways.